Limiting a federation rule to one workload identity, or to all identities sharing a common beginning, depends on the JWT `sub` claim in Claude Platform's Workload Identity Federation. For a single identity, write out the whole subject and it is compared exactly. For a group, write the shared leading characters followed by `*`, and `sub` has to begin with whatever precedes the asterisk. Uppercase and lowercase letters are treated as different characters. The matcher for both cases is `subject_prefix`, a string in the rule's `match` block.